An accountant had Claude run code on some sample figures, then asked in the same chat about his own grocery spending. Claude didn't draw on his bank data, even though the bank is connected.

His bank is linked through Personal Finance, Claude's US-only beta for Pro, Max, and Ultra plans. A chat that already ran code or made files, or that started from an artifact, can't use linked accounts, so he should start a new chat outside of a project.

Other checks apply too. On iOS or Android, he updates the app. He asks Claude to use his linked accounts and confirms that Plaid, the bank connector, is on under "+" and then "Connectors." If the app still fails, he goes to claude.ai in a browser and starts a new chat with the same account.